Before adding anything new to his team's tools, the producer of a three-person indie studio likes to know exactly what it contains. His designers build in RPG Maker MV, and one of them has suggested RPG Maker Helper by oasis-b from the Claude marketplace. He asks what comes in the package.

RPG Maker Helper includes one skill and five commands. The skill is named `rpg-maker-helper` and applies when someone works on an RPG Maker MV or MZ game. The commands each start with a slash and handle one job:

- `/bug-hunt` finds bugs and explains each fix in the editor.
- `/explain-map` walks through one map.
- `/plugin-audit` checks plugin order and conflicts.
- `/trace` follows a switch, variable, item or quest through the game.
- `/world-map` draws every map and how the maps connect.

The whole plugin is read only.